**Which client name does a plugin server sign-in use?**

*Our authorization server only accepts client names we've listed. What do I allow for a plugin's MCP server in Claude Desktop on 3P, and is it registered just once for the company?*

Allow a name in this pattern, taking the plugin name from `plugin.json` and the server name from `.mcp.json`:

```
Claude Code (plugin:<plugin-name>:<server-name>)
```

Registration isn't a one-time event for the organization. For sign-in outside Code, each user's first sign-in on a device registers a client, and signing in again after clicking **Disconnect** registers one too. Check any limit that your authorization server puts on registrations, such as an hourly limit per network address.